Before committing to a project, a consultant wants evidence that a model can read dense financial tables from page pictures and return something she can paste into a report. She also wonders what happens when a requested detail is absent.

The sample output in the Claude Cookbook recipe "Using Haiku as a sub-agent" (March 13, 2024) speaks to both points. Called through the Claude API from Python, Claude Haiku 5.5 received Apple's Q4 FY23 financial statements as PNG page images. It returned Markdown tables covering total net sales, net sales by category, and products versus services. One row read:

```
| **Total Net Sales** | $89,498 million | $90,146 million | $(648) million | (0.7%) |
```

Asked for the filing or release date, Claude Haiku 5.5 answered that it was "Not explicitly stated in the provided document pages." This is a single sample run; she can test her own statements by rendering the pages as images and sending them with a structured extraction prompt.